**`_is_base_client()`**

`_is_base_client()` is the part of the Anthropic Python SDK that keeps subclasses of the `Anthropic` client off the first-party credential chain. The SDK's CLAUDE.md contributor guide names three such subclasses:

```python
AnthropicAWS
AnthropicFoundry
AnthropicGoogleCloud
```

All three are platform clients, and the stated reason for excluding them is that each has its own auth.